A law professor drafted a set of teaching prompts and would like to offer them to Claude for Legal, yet she also plans to use the same material in her own course book. She worries that contributing means giving it away. The project's Individual Contributor License Agreement v2.2 says of itself: "It does not change your rights to use your own Contributions for any other purpose." What she grants is a license to Anthropic, PBC and to recipients of software that Anthropic distributes. Apart from that license, she reserves all right, title, and interest in and to her Contributions. Under those terms she can submit the prompts and still use them in her book.